An application that wants to display what Claude changed in a sandbox file can take a ready-made diff from the Claude API's code execution response:

```json
{
  "type": "text_editor_code_execution_str_replace_result",
  "old_start": 3,
  "old_lines": 1,
  "new_start": 3,
  "new_lines": 1,
  "lines": ["-  \"debug\": true", "+  \"debug\": false"]
}
```

The entry in `lines` starting with `-` is the removed text, and the one starting with `+` is its replacement. Such a result answers a `text_editor_code_execution` call that gave `path`, `old_str`, and `new_str` to the `str_replace` command.